At a logistics firm, Priyanka has a list of twelve outdated access groups in the company's Claude Enterprise organization. She plans to delete them all in one scripted run. Five of them were created by the company's identity provider, and the directory is still connected.

Those five have to come off her list. The Claude API's beta Delete RBAC Group endpoint (`DELETE /v1/organizations/rbac_groups/{rbac_group_id}`) removes RBAC Groups, meaning role-based access control groups, but it has one exception tied to a group's origin. A group provisioned by an identity provider has source type `"scim"`, and the API cannot delete a `"scim"` group while a directory is connected. Priyanka therefore sorts her list by source type and sends delete requests only for the seven other groups. The endpoint itself is open to Claude Enterprise organizations only.